**Q: I maintain hooks and a status line script for Claude Code. What new events or fields did 2.1.69 give me to work with?**

Claude Code 2.1.69 added one hook event and three fields. The new event, `InstructionsLoaded`, fires when CLAUDE.md or `.claude/rules/*.md` files are loaded into context.

Hook events gained two fields that identify agents. `agent_id` is provided for subagents, and `agent_type` is provided for subagents and for `--agent`.

Status line hook commands gained a `worktree` field holding the name, path, branch and original repo directory. That field is supplied when Claude Code is running in a `--worktree` session.